**Reading a `requires_action` event field by field**

The JSON below is what a client of Claude Managed Agents (beta) sees on the primary thread, the session-level stream at `/v1/sessions/{session_id}/events/stream`, when a subagent is blocked on the client.

```json
{
  "type": "session.thread_status_idle",
  "id": "sevt_01ABC...",
  "session_thread_id": "sthr_01DEF...",
  "agent_name": "code-reviewer",
  "stop_reason": {
    "type": "requires_action",
    "event_ids": ["sevt_01XYZ..."]
  }
}
```

- `type` says a thread has gone idle, and the `requires_action` stop reason says it is waiting for your client.
- `session_thread_id` names the thread that raised the request, and `agent_name` names its agent, here `code-reviewer`.
- `event_ids` lists the calls that need an answer.

The event is visible here because the server cross-posts to the primary thread whatever a subagent needs from you, such as permission for a tool call or a custom tool's result. Permission is needed under the `always_ask` policy, and under `auto` when the server reaches no determination.

Your reply is `user.tool_confirmation` with `tool_use_id` for a permission, or `user.custom_tool_result` with `custom_tool_use_id` for a custom tool. The server forwards it to the right thread without further addressing. In the Python SDK, this fragment sits inside the event loop of a tool confirmation handler and allows each ID in `stop_reason.event_ids`:

```python
for event_id in stop.event_ids:
    client.beta.sessions.events.send(
        session.id,
        events=[
            {
                "type": "user.tool_confirmation",
                "tool_use_id": event_id,
                "result": "allow",
            }
        ],
    )
```

Restrict this loop to sessions that define no custom tools and don't run in a self-hosted sandbox. It can also receive a 400 error, because the idle event may reach the primary stream before the event of a call that it lists.